**Server's connected, skills are missing, and its `/mcp` page has no Protocol row. It's a stdio server launched with `npx`. Ideas?**

A missing **Protocol** row on a connected server's `/mcp` page in Claude Code points to two things worth checking. First, verify that the server supports revision 2026-07-28 or later of MCP (Model Context Protocol), and that it does so over HTTP or stdio.

Second, since yours is a stdio server, time its startup. If it needs more than 3 seconds to start, replace `npx` in the server's command with the installed program. After making that change, select **Reconnect**.